Reviewing an agent's actions and its consumption in Claude Managed Agents draws on two resources. Usage totals are provided for each session, and the Claude Console offers a view of the session. A developer checking what happened in a particular run can use both. The feature that groups the Console view with the per-session totals is the session viewer.